**We allowlist exact subjects on our Claude Tag gateway. Someone deleted and recreated a Slack channel, and now its requests are rejected. I thought those IDs were permanent?**

They aren't. An agent is Claude's identity in one Slack channel, and agent IDs change when a channel is deleted and recreated. A token's subject names the agent, so your list needs updating. Copy the channel's current subject from its **Advanced** tab and replace the old entry.

A channel's agent ID can also change when the channel is shared with another workspace in your Enterprise Grid, or when it stops being shared. If the ID changes in either case, update the gateway's list.